A rating of Critical requires both high likelihood and high impact under the method in Anthropic's Operations plugin; every other pairing comes out as High, Medium or Low. The rating is read from nine combinations formed by crossing three likelihood levels with three impact levels, each level being High, Medium or Low. This 3×3 grid is the risk assessment matrix of the plugin's risk-assessment skill, published in anthropics/knowledge-work-plugins.